**Giving only some members the unified Claude experience**

An Enterprise admin who wants a limited group to use Claude's combined chat and Cowork experience can't do it through custom roles alone. The organization as a whole must have the experience enabled as well, and as soon as it does, anyone holding the built-in User, Admin, Owner or Primary Owner role can use it. The switch that has to be on, in Organization settings > Capabilities, is Chat and Cowork unified.